If Claude on an Android device can't work with someone's fitness data, four requirements are worth checking. The plan must be Pro, Max or Ultra, the device must run Android 14 or later, Health Connect (Android's central platform for health and fitness data) is needed, and the user must currently be in the US. Together these define who can use the beta health features of Claude on Android.